A 1,300-character summary of what a custom Agent Skill does is too long for the Claude API and has to be cut to 1,024 characters or fewer. Leaving the summary blank is not an option either, and wrapping parts of it in XML tags is prohibited. The text in question is the `description` value in the YAML frontmatter of `SKILL.md`, the file that sits at the top level of the Skill's folder of instructions, scripts and resources.